**"Branch doesn't exist yet" when moving a Claude Desktop cloud session to the Claude Code CLI. Fix?**

Get the branch onto your machine. Cloud sessions in the Code tab of Claude Desktop can create branches that your local repository doesn't have, which is what triggers the message. Go back to the session in the desktop app, click the branch name, and select **Copy branch name**. With that name on your clipboard, fetch the branch locally with Git: run `git fetch origin <branch-name>` and then `git checkout <branch-name>`, pasting the copied name in place of the placeholder.